A developer at a cosmetics manufacturer downloads every Claude add-on record, then sorts and trims the rows in his own code to report which company-owned ones appeared in September 2026.

The Plugins API for Claude Enterprise organizations can do that narrowing itself. `GET /v1/organizations/plugins` returns plugins from the organization's marketplaces and from members' personal marketplaces together, ordered by `created_at` descending, so the newest come first. Its filters are `owner_type` (`organization` or `user`), `marketplace_id`, `owner_user_id`, and four date bounds that take RFC 3339 timestamps: `created_at[gte]`, `created_at[gt]`, `created_at[lte]` and `created_at[lt]`.

Filters combine with AND, so a plugin must satisfy all of them. For his report he sets three:

```
owner_type=organization
created_at[gte]=2026-09-01T00:00:00Z
created_at[lt]=2026-10-01T00:00:00Z
```

The call needs an Enterprise Admin API key with the `read:plugins` scope.